**The `--trust-workspace` flag**

`--trust-workspace` tells Claude Code's `claude ultrareview` subcommand to trust the current folder for one run only, without asking. It fixes `Error: Workspace not trusted` in CI jobs and scripts that launch ultrareview, the research preview cloud code review:

```bash
claude ultrareview 1234 --trust-workspace
```

The flag takes no value, so a PR number or base branch goes before it. It requires Claude Code v2.1.309 or later. Use it only on a folder whose code you trust, because git and Claude Code can then run programs named in its git configuration and project settings.